**Adding privileged context partway through a Bedrock session**

An application may want to give a beta Managed Agents session on Amazon Bedrock extra privileged context that lasts from the current turn onward while the top-level system prompt stays in place. On models that accept mid-conversation system messages, and only on those, the context can be appended as a `role: "system"` turn. It has to sit last in the `events` array, directly after the `user.message`, `user.tool_result` or `user.custom_tool_result` it goes with, and no second one is allowed in the same request. The Send Events entry for this is the system message event.